**I'm writing types for Managed Agents session events. Can I assume every event has the same base fields?**

For persisted events, yes. Every persisted Claude Managed Agents event has `id`, `type` and `processed_at`. The last is an ISO 8601 timestamp that gets set when the event finishes processing, and on an event you sent it can be `null` while that event is queued.

The preview events are different. `event_start` and `event_delta` exist only on the stream, and they preview another event. Of those base fields they carry only an `id`, and it is the `id` of the event being previewed. Code that reads the stream shouldn't expect `processed_at` on them.